Home mechanics restoring old motorcycles keep one troubleshooting chat open for an entire rebuild. On Claude Haiku 4.5, the app's developer split these chats when they grew too long. After moving to Claude Sonnet 5.6, she relaxed the splitting and then saw input usage on late turns rise beyond what the visible messages explained.

Two changes meet here. Compared with Claude Sonnet 4.5, Sonnet 4 and Haiku 4.5, Claude Sonnet 5.6 has a larger context window and a larger output limit, so a rebuild chat has more room and a single reply can run longer. Claude Sonnet 5.6 also keeps thinking, the reasoning from earlier turns, in context, and that thinking is billed as input. Long conversations can cost more as a result.

Her cost estimate should come from full-length chats, measured late in the conversation, since short tests contain little accumulated thinking.